# Study notes: reading `/code-review` and `/context` from a Claude Agent SDK for TypeScript host

A host that displays slash command output should know how two commands changed in versions 0.3.347 and 0.3.352.

**Importance in `/code-review` is marked by absence.** Version 0.3.347 removed the Important label and the emoji from the findings list. Three labels mark a finding as something other than important: Nit, Pre-existing and Ungraded. Everything else counts as important. A filter that searches for the word Important would match nothing, so invert it:

```ts
const OTHER_LABELS = ['Nit', 'Pre-existing', 'Ungraded'];
const isImportant = (label: string) => !OTHER_LABELS.includes(label);
```

**What the list contains depends on model and effort.** Version 0.3.352 changed `/code-review` for Opus 5.5 and Fable when they run below max effort. In that case the command looks for missed bugs and hides minor findings. Passing `--include-nits` or `--include-pre-existing` brings hidden findings into view.

**Rows in `/context` have identifiers.** Each category in the command's structured usage received an `id` in 0.3.352, which lets a host locate a row without comparing display names.

**An account label changed alongside them.** For a subscription login whose plan is unknown, 0.3.352 made `subscriptionType` in the account info say "Claude subscription" where it previously said "Claude API". A status bar that compares this string needs the new value.